Zoom Meeting SDK Web Component View, the embeddable meeting UI, supports core meeting functionality. It does not necessarily match Client View, the SDK's full-page UI, since some Client View features may not be available in it. For anyone who wants additional features, the Zoom plugin's Component View skill says to contact Zoom Developer Support and request them.